**Prompt caching on the Claude API: is it a money thing or a speed thing?**

Both. Prompt caching works by caching and reusing prompt content. When it stopped requiring a beta header on December 17, 2024, Anthropic stated that it could reduce costs by up to 90 percent and latency by up to 80 percent. The larger number belongs to cost and the smaller one to latency, which is the time you wait for a response.

Each figure is an "up to" maximum, not a guaranteed result. The price of a cache read also differs by model, so no single figure holds for every Claude model.